**Two agents, which one gets the messaging tool?**

*Agent A cleans up files and just reports how it's going. Agent B writes code snippets that users copy while it keeps working. Both run Claude Fable 5. Is `send_to_user` worth adding to each?*

Add it to Agent B. `send_to_user` is a client-side tool that puts a message in front of the user verbatim without ending the agent's turn. It belongs wherever your UX depends on delivering content, or direct user interactions, word for word in the middle of a task, and snippets that users copy fit that description.

Agent A only narrates routine progress. For that kind of agent, the model's own summaries are typically adequate, so you can leave the tool out.